**Measuring what a Claude Code plugin changes**

To learn whether a plugin improves results, compare scored runs that load it against runs that don't. Claude Code can do this for you: it takes the plugin's eval cases, repeats each one several times in isolated sessions with the plugin present, and by default repeats it with the plugin absent too. The resulting report shows the gap. The shell command for this is `claude plugin eval`, available from Claude Code v2.1.269 onward, with an optional target and options.